If the setup script, environment variables, and network access level of an environment chosen for a Claude Tag scope stop applying in a Slack channel, check whether a guest is in that channel. With a guest present, sessions can be placed on the standard environment, and the scope's environment is ignored for as long as that lasts. The cause is the **Channel only** value of **How should Claude work in channels with guests**, which works on scopes where the **New** Claude Tag version answers.